**A colleague told me the demand letters that come out of Anthropic's litigation-legal plugin are fully cited and ready to go out the door. Is that how it works?**

No. The letter is a draft for attorney review, and it contains `[CITE:___]` placeholders for legal authority that counsel fills or confirms before sending. Two skills in the claude-for-legal Litigation Counsel Plugin produce it. First, **demand-intake** adaptively gathers context for the letter: the parties, the facts, the leverage and privilege filters. Then **demand-draft** runs an FRE 408 / privilege gate, a check that comes before any drafting. After the gate it drafts the letter as a `.docx`, writes a post-send checklist and offers to create a matter.